**I'm pretty new to digging through logs and I'm bad at query syntax. If I hook Sazabi up to Claude, can I just ask about my logs in normal words?**

Yes. With the connector for Sazabi, an AI-native observability and security platform, Claude can work directly with your production data, and one of the listed uses is asking questions about your logs in plain English. The example given in Sazabi's Claude marketplace listing is "why did checkout errors spike last night?" You put a question like that to Claude in ordinary words, and Claude works with the production data that Sazabi holds, so you do not have to leave Claude to search the logs.